**List Review Notices on Claude Platform on AWS: full curl command**

List Review Notices, a beta Claude API endpoint, returns Anthropic's compliance review notices, newest first by default. On Claude Platform on AWS the complete request looks like this:

```bash
curl https://aws-external-anthropic.$AWS_REGION.api.aws/v1/compliance/review/notices \
    -H 'anthropic-version: 2026-10-21' \
    --aws-sigv4 "aws:amz:$AWS_REGION:aws-external-anthropic" \
    --user "$AWS_ACCESS_KEY_ID:$AWS_SECRET_ACCESS_KEY" \
    -H "x-amz-security-token: $AWS_SESSION_TOKEN" \
    -H "anthropic-workspace-id: $ANTHROPIC_AWS_WORKSPACE_ID"
```

The command combines a regional host, a version header, SigV4 signing, an AWS key pair, a session token header and a workspace header. It sends no query parameters, all of which are optional.